Phase 3 of the Intuition Pumps workflow, "Avoiding Common Traps," is the step in the scientific-problem-selection skill of Anthropic's Bio-Research plugin where research ideas are evaluated critically after being generated. The ideas come from intuition pumps, the skill's systematic ideation prompts. Phase 3 checks them against five common traps: The Truffle Hound, Applying Existing Tool to New System, Jumping on the First Idea, Too Many Fixed Parameters, and Too Few Fixed Parameters. Each trap comes with a warning and a self-check question.